**Q: I listed my server's tools with the MCP Inspector CLI and it worked. That proves it supports the 2026-07-28 protocol, doesn't it?**

Not if you used the default settings. The Model Context Protocol Inspector defaults to the `legacy` protocol era, which exercises only the 2025-era handshake. To check that a server answers 2026-07-28 clients, list its tools in the `modern` era, then repeat the command in the `legacy` era so that both are covered. For a Node server built to `build/index.js`:

```bash
npx @modelcontextprotocol/inspector --cli node build/index.js --protocol-era modern --method tools/list
npx @modelcontextprotocol/inspector --cli node build/index.js --protocol-era legacy --method tools/list
```

With the TypeScript MCP weather example server, both runs list `get_alerts` and `get_forecast`.